The container spec for a museum-ticket comparison agent was copied from another service. It mounts the host's home directory, injects the team's shared secrets as environment variables, reuses yesterday's browser profile, and shares a scratch volume with a second tool that Claude can call.

All four lines should change before this container hosts a browser for the beta browser toolset in Claude's Python or TypeScript SDK:

* **Mounts:** nothing from the host except the upload and download directories you configured. An agent with none configured mounts nothing.
* **Environment:** no credentials.
* **Profile:** a fresh one at the start.
* **Other tools:** no filesystem shared with any other tool Claude can call.

These settings apply to the dedicated, minimal-privilege container or VM that each session's browser runs in. The code that calls the API belongs outside it.